**I'd love to skip the manual work. If Claude Code adds user profiles to my app, is my cloud setup finished?**

Only the code portion is finished. Claude Code has a subcommand for this:

```
/claude-api user-profiles
```

It adds user profiles to your code, and the code it writes places each user profile ID (the value that attributes a request to an end customer) where your cloud platform expects it. On Amazon Bedrock, for instance, that place is the request body.

Linking remains your job, because the subcommand does not link accounts, projects, or organizations. A Bedrock user still has to link each AWS account that sends user profile IDs to the organization that creates the profiles. On Claude Models on Google Cloud (Google managed), the same goes for each Google Cloud project that sends IDs.